**Reading and updating a Zoom Video SDK session's live stream**

Changing the livestream status of a Zoom Video SDK session calls for `PATCH /videosdk/sessions/{sessionId}/livestream/status`, known as `sessionLiveStreamStatusUpdate`. Updating the live stream itself is a separate operation, `PATCH /videosdk/sessions/{sessionId}/livestream`, named `sessionLiveStreamUpdate`. Fetching its details uses GET on that same shorter path, and the partner-built Zoom plugin's Video SDK reference gives that operation the ID `getLiveStreamDetails`.